**Q: If my orchestrator spins up three workers, that's three API calls, right?**

It's four. The orchestrator-workers pattern, as implemented in the Claude Cookbook's Python recipe "Orchestrator workers" (December 19, 2024), needs N+1 LLM calls. One call goes to the orchestrator, the central LLM that analyzes the task and writes the subtask descriptions, and one more goes to each of the N workers, the LLMs that execute those subtasks. Three workers therefore mean four calls, and five workers mean six.

Those extra calls add both cost and latency, which the recipe lists as a limitation. Remember too that the orchestrator decides at runtime which subtasks to create, so the breakdown depends on the input.